A developer on an online-tutoring platform pulls the whole activity history for her Claude API organization and searches it by hand for signs that Anthropic kept a message past normal retention. A server-side filter does this job.

With Access Transparency enabled, preservations appear as `cmek_preserve` activities on the Compliance API Activity Feed. She can request only that type with `activity_types[]`:

```bash
curl --fail-with-body -sS -G \
  "https://api.anthropic.com/v1/compliance/activities" \
  --data-urlencode "activity_types[]=cmek_preserve" \
  --data-urlencode "limit=50" \
  -H "x-api-key: $ANTHROPIC_COMPLIANCE_ACCESS_KEY" \
  -H "anthropic-version: 2026-10-21"
```

This is the same request used for `anthropic_access` events, which record human views by Anthropic personnel, with only the activity type changed. The Compliance API must be turned on for the feed to be readable, and the example authenticates with a Compliance Access Key.